While testing a new proxy for his school district's Office users, Dmitri sends a request with no token at all, and the proxy answers it. He had copied only the model routing lines into his config.

A LiteLLM proxy with no master key accepts every request without authentication. The example `config.yaml` files that route the Claude for Microsoft 365 add-ins through LiteLLM to Amazon Bedrock, Google Cloud Vertex AI or Microsoft Foundry all end with the same two blocks:

```yaml
litellm_settings:
  drop_params: true

general_settings:
  master_key: os.environ/LITELLM_MASTER_KEY
```

The second block reads the master key from the `LITELLM_MASTER_KEY` environment variable, so Dmitri must set that variable before the proxy starts. The key should be a long random value starting with `sk-`, kept in a secret manager and given to administrators only, since its holder has full admin access to the proxy. LiteLLM is third-party software that Anthropic does not endorse, maintain or audit.